**What device configuration needs from AWS**

Configuring devices for Claude Desktop on 3P with Amazon Bedrock takes four pieces of information. One is the 12-digit ID of the AWS account that received the permission set assignment, and another is that permission set's name. The third is the region in which Identity Center is enabled, which is not necessarily the Amazon Bedrock region. The fourth is the AWS access portal URL, either `https://d-xxxxxxxxxx.awsapps.com/start` in form or the organization's custom subdomain. The administrator records them from the **Settings** page of IAM Identity Center.